Marisol runs marketing for a small studio that publishes a meditation app. Each week she wants to know how her app stands against rival apps, which search terms deserve attention, and what is happening in the markets she cares about. She would prefer to ask these things as questions in Claude.

The AppTweak plugin fits that goal. It is listed in the Claude plugin marketplace on claude.com, and it lets users ask questions about apps, keywords, competitors and markets and analyze them using AppTweak data. Those four subjects match Marisol's weekly list: her own app, its keywords, the competing apps and the markets.

To get it, she opens the listing at https://claude.com/marketplace/plugins/apptweak and selects "Add to Claude", which opens in a new tab.